**Q: How much Claude API credit comes with Max versus Ultra?**

A Claude Max subscription includes $100 USD of Claude API credit per month, while Claude Ultra includes twice that, $200 USD per month. Both amounts are delivered to the Claude Console organization that you link to your plan, and they refresh each billing cycle (monthly on annual plans). Plan around the monthly figure, because whatever you leave unspent expires at the end of the period. A Max subscriber who uses $40 of the $100 loses the remaining $60 and starts the next period with a new $100.